It is November, and the owner of a catering company wants only her contractor list, with no quarterly estimate. She uses the `tax-prep` skill in Anthropic's small-business plugin, which takes two arguments.

`--mode` accepts `quarterly`, `1099`, or `both`. `--year` defaults to the current year. When `--mode` is left out, the skill infers it from the date: October through January defaults to `both`, and every other month defaults to `quarterly`. In November, a bare `/tax-prep` would therefore default to both the 1099 list and the estimate. To get the contractor list alone, she sets the mode:

```
/tax-prep --mode 1099
```

If she were running this in January for the year just ended, she would also pass `--year`, since it otherwise defaults to the current year.